**Q: What counts as a "quality bar" when cutting Claude API costs, and why bother if the bill is what I care about?**

The quality bar is whatever your project uses to check its LLM calls: an eval, a test suite, or outcome checks. It matters because a lower bill is ambiguous without one. Spend can fall because waste was removed, or because the outputs got worse, and with no check you cannot tell savings apart from regressions. Claude API spend is measured per completed task, and a failed attempt still bills its tokens, then the retry. If a project has no such check, the cost report should say so prominently, and the developer is asked what outcome check they can provide.